A bicycle shop owner sends Claude three photos of a helmet over several messages: front, side and the vents from above. Later he asks for an ad image and wonders whether all three will count.

The QuickDesign skill, from the anthropics/claude-plugins-community repository, tells Claude to check what the user uploaded before drafting the prompt. Running a single-image edit when the user gave multiple product photos is on its list of common mistakes, and the instruction is direct: "if they sent 3 product angles, use 3 product angles."

The reason is that details left to prose must be imagined by nano-banana-2, which almost always invents ones that don't match, and each angle carries information the others don't. So each helmet photo gets its own `--reference-image` flag on `quickdesign image generate --model nano-banana-2`, and the prompt cites each by its order-based label, such as `@Image2`.